The owner of a yoga studio wants a short looping clip for the screen in her lobby. Nobody speaks in it, no product has to look exact, and her budget is tight.

For this case the QuickDesign skill's UGC video pipeline departs from its default model, `seedance-2.0-r2v`, and names `kling-2.1-standard`. The listed situation is a budget-tight, simple loop with no need for voice or product fidelity, and the reason given is that the model is cheaper.

The skill states two limits. `kling-2.1-standard` has no `@Image1` references, the labels that anchor identity and setting to a reference image. It also has no `audio_urls`, the audio reference that keeps one voice across segments. The pipeline therefore restricts it to single segments only, which suits the lobby loop but not a multi-segment video with a speaking presenter.